**Q: I pointed my Claude Code self-hosted runner at our self-hosted Agent Proxy. Do I need another setting so it registers through the proxy, or does it still sign up with Anthropic on its own?**

No extra setting is needed. Once a self-hosted runner has the Agent Proxy's address, registering through the proxy is the default. After that, the tokens held by the runner and by the sessions running on it work only through an Agent Proxy for their environment. There is an exception to keep in mind: some tokens on the runner also work without the proxy, including the secret that the runner starts with and some of a session's tokens. Keep the runner egress rule, which limits the runner's outbound traffic, in place for that reason.